Loading an entire webpage or PDF into Claude's context can use many tokens when only a few details are wanted. To avoid that, Claude can write code that trims the fetched material, run it, and load only what remains. This behavior is called dynamic filtering, and it comes with web fetch tool versions from `web_fetch_20260209` onward, including `web_fetch_20260318`. It works on Claude 4.6 and later models plus Claude Mythos Preview, but not on Azure-hosted Microsoft Foundry deployments. The earliest version that turns it on looks like this in `tools`:

```json
{"type": "web_fetch_20260209", "name": "web_fetch"}
```